**I'm new to MCP Apps. What files does the user interface side actually consist of?**

In the basic MCP App pattern there are two: an HTML page and a TypeScript module. For an app that shows the server time, the page is `mcp-app.html` and the module is `src/mcp-app.ts`. The HTML holds the elements the user sees. The module uses the `App` class from `@modelcontextprotocol/ext-apps` to communicate with the host, meaning the application that renders your UI, such as Claude or Claude Desktop. A module script tag in the page's body ties the two together:

```html
<body>
  <p>
    <strong>Server Time:</strong>
    <code id="server-time">Loading...</code>
  </p>
  <button id="get-time-btn">Get Server Time</button>
  <script type="module" src="/src/mcp-app.ts"></script>
</body>
```

The TypeScript module looks up those elements by `id` and updates them as tool results come in.